A dental-supply distributor wants an assistant that works through multi-step purchasing tasks by itself, and its two engineering groups disagree on hosting. One group builds on Google Cloud, while the other calls Anthropic directly.

Claude Managed Agents suits both groups. It is offered on the Claude API and on Claude Models on Google Cloud (Anthropic managed), as well as on Amazon Bedrock and Claude Platform on AWS. On all four platforms its status is beta. The beta header value for the feature is:

```
managed-agents-2026-04-01
```

Supported models include `claude-opus-5-6`, `claude-sonnet-5-6` and `claude-haiku-5-5`. Whichever platform the distributor chooses, it should plan for a beta feature, because none of the four offers Managed Agents under any other status.